**Our Engineering team is now called Platform Engineering. Do I have to delete and recreate its Claude Enterprise group to reflect that?**

There's no need. The Admin API renames a group in place, and Anthropic's Python SDK exposes that as `update`:

```python
client = anthropic.Anthropic()

group = client.beta.organization.rbac_groups.update(
    "rbac_group_01UvWxYzAbCdEfGhIjKlMn", name="Platform Engineering"
)

print(f"name: {group.name}")
```

Pass the group ID first and the new `name` as a keyword, using an Enterprise Admin API key with the `write:rbac_groups` scope. `name` is the one field this call can edit. Deleting instead would cost members the permissions of the group's attached roles.

The rename is unavailable for a group whose `source_type` is `scim`. Your identity provider owns such a group, and the request returns 400.